**If I attach the `thinking-display-titles-2026-12-01` beta to my Claude Managed Agents setup, will the agent start emitting status lines?**

No. Thinking titles, the short lines that say what Claude is working on while it thinks, are available only on the Messages API, where they are in beta. They are switched on through `thinking.display`, and a Managed Agents agent has no `thinking` field at all. With no field, there is no display setting that could hold `"titles"`.

For an agent, follow its progress with session events. If your product also makes direct Messages API calls, those calls can use titles: stream the request, set `thinking.display` to `"titles"`, and send that beta header each time.